Subtotal: For Brands, a plugin in the Claude marketplace, brings Subtotal's purchase data into Claude. That data is verified purchase history that consumers choose to share from their retailer accounts. The plugin is meant for marketing, insights and operations teams, who can put their questions in plain English instead of writing SQL queries or exporting reports.